A film festival's developer asks her new screening-schedule agent "are you connected?" and gets a friendly yes. She wants firmer evidence before submissions open.

Her agent authenticates with a `wag` credential, a workload authorization grant. This beta feature of Claude Managed Agents gives an agent access to an MCP server under its own identity. Verifying it requires an actual tool call in a session:

1. Send a message that needs one of the server's tools, such as a request to list Friday's screenings.
2. Confirm the tool call if it requires approval.
3. Search the session's events for `agent.mcp_tool_result` and check that it holds the tool's output rather than an error.

One more check applies when the MCP server provides logs or a dashboard. She should look there and confirm that the call appears under the schedule agent and not some other agent.